**Getting access to self-hosted Claude Managed Agents**

Self-hosted Claude Managed Agents is available by request. The request goes to your Anthropic account team, which is the contact for organizations that don't have access yet. Members of a Claude Console organization that already has access take a different route: they sign in to the Claude Console at platform.claude.com and switch to that organization.